Five questions come up in any loop that a developer writes by hand to let Claude call tools through the Claude API. Is a tool needed right now? The response's `stop_reason` field answers that. What exactly should run? A `tool_use` block says so. Where does the output go? Into a `tool_result` block. Which call does that output belong to? `tool_use_id` provides the link. Did the tool fail? The `is_error` flag reports it. These five elements are the pieces of the tool-use protocol.